A developer who wants Claude to work in a browser or on a desktop through the Anthropic Python or TypeScript SDK can pick a ready-made partner driver instead of writing one. For webpages, where the beta browser toolset applies, the options are Browser Use, Browserbase's Stagehand driver, and E2B. Desktop control goes through the beta computer toolset, with drivers from Daytona and E2B. The only one of these four partners covering both toolsets is E2B.